Two separate costs make up what an organization pays on a usage-based plan: one for letting each user onto the platform, and another for the tokens those users consume. That split is how the Claude Enterprise plan is priced, unlike the Team plan. Paying for an Enterprise seat buys no tokens, so activity in Chat, Claude Code, and Cowork is charged additionally at standard API rates, based on real consumption.